A retired couple types "Plan a 5 day road trip split between Zion and Bryce Canyon for the first week of October" into a chat their son set up, and they ask him what is happening while they wait.

The app is the road trip planner quickstart, built on Claude Managed Agents, whose planner agent is configured on `claude-sonnet-5`. The agent first resolves the parks through `/parks?q=...`, then plans from what the APIs return. The right rail shows each `curl` it runs in its sandbox. It budgets itself to five per question, each against an allowed host and authenticated with a key it cannot read. The "thinking..." status appears the moment reasoning starts because it comes from the `agent.thinking` preview, an early signal on the event stream; the buffered thinking event only lands when thinking ends. The reply then renders as the model writes it.